The worker is the process that runs tools such as `bash` for a self-hosted Claude Managed Agents session, and it does so by polling the session's environment. Claude's replies don't depend on it, so a session with no worker can look healthy at first. The problem shows at the first tool call that needs a worker: the session waits there and reports no error. Once a worker runs that call, the session picks up again, so check first that a worker is polling the environment.